The designer of a tabletop role-playing adventure generator has one agent coordinating several others that write maps, monsters and dialogue. She would like a graphical view of all of them at once, and she assumes that means pasting her API key into some web page.

The Anthropic CLI, `ant`, can show a Claude Managed Agents session in the browser without that step:

```sh
ant beta:sessions connect sesn_011CZkZAtmR3yMPDzynEDxu7 --web
```

The `--web` flag replaces the terminal view with the Console's session viewer, served from a local server on `127.0.0.1`. The page communicates only with the `ant` process on her machine. That process makes the API calls, so her credentials stay inside the CLI. The browser viewer follows every thread of a multiagent session, whereas the terminal view follows only the primary thread. The printed URL works once, within two minutes.